**`common-issues.md` (Zoom plugin, REST API troubleshooting)**

`common-issues.md` is a troubleshooting file titled "Common Issues (REST API)" in the Zoom plugin, a Claude plugin kept at `partner-built/zoom-plugin` in Anthropic's knowledge-work-plugins GitHub repository. Its full path is `partner-built/zoom-plugin/skills/rest-api/troubleshooting/common-issues.md`. The file has three topics: pagination, token expiry and scopes, and webhooks. It complements `common-errors.md`, which deals with HTTP codes and Zoom error codes. Its "Also See" list names `common-errors.md` again, along with `token-scope-playbook.md`.